Ready servers and a failed `helm upgrade` can occur together after you restore a self-hosted Claude Managed Agents database on Kubernetes. Consider a backup taken on Monday and an environment key created on Wednesday. Restoring Monday's backup produces a database with no record of that key. The servers start, but the Job that runs next and verifies each environment's key against the database fails, so check whether that environment key needs replacing.